**What values of `Thinking` are actually legal for Claude Opus 5.5 in Go? I've tried two and got a 400 both times.**

Thinking is always on for Claude Opus 5.5, as it is for Claude Opus 5.6 and Claude Sonnet 5.6. That leaves two working choices in the Anthropic Go SDK, and they are equivalent: omit `Thinking` from `anthropic.MessageNewParams`, or send the adaptive union.

```go
adaptive := anthropic.ThinkingConfigAdaptiveParam{Display: anthropic.ThinkingConfigAdaptiveDisplaySummarized}

// inside anthropic.MessageNewParams:
Thinking: anthropic.ThinkingConfigParamUnion{OfAdaptive: &adaptive},
```

The two settings that fail on these three models are `OfDisabled`, which returns a 400 at every effort level, and the token-budget helper `ThinkingConfigParamOfEnabled`, which also returns a 400. To change how deeply the model thinks, set `Effort` under `OutputConfig`.